A high school maths coach grades her team's competition proofs on the train, with no laptop or software. She has noticed that students who check their own work keep approving arguments that turn out to be broken, and she wants a list of checks she can do in her head.

Anthropic's math-olympiad plugin, in the claude-plugins-official GitHub repository, includes such a list. The reference file `plugins/math-olympiad/skills/math-olympiad/references/verifier_patterns.md` is titled "Verifier Patterns — Olympiad Subset" and is written for a verifier with "no tools, only reasoning". Each pattern is a mental check to run on a candidate proof. The file describes them as "the specific ways proofs go wrong that self-verification misses." A pattern states the check itself, what it catches and how to run it, so she can take a finished proof and go through the checks one at a time.